**One app, two complaints: code-review answers skim the surface, and the FAQ endpoint is slow and pricey. I planned to turn thinking off for the FAQ. Sound?**

Start with effort for both. On Claude Platform, effort changes how readily and how deeply Claude thinks, where thinking is the reasoning it does ahead of the answer.

For code review, raise effort, since shallow answers are the sign that more thinking is needed. For the FAQ endpoint, lower it, which is the fix when routine requests cost too much or take too long.

Turning thinking off is the weaker first move. Only a few models allow it: in the Messages API, `thinking: {"type": "disabled"}` works solely on models that accept that value. Lower effort is the better first step.